Marta maintains an agent that drafts release notes for a game studio. Her latest edit to it is experimental, and she wants the team's standing setup to run the earlier version that everyone has tested.

In the Claude API's beta Managed Agents, the `agent` parameter of Create Deployment (`POST /v1/deployments`) decides which version gets deployed. It has two forms. The short form is the agent ID as a string, which pins the latest version:

```json
{"agent": "YOUR_AGENT_ID"}
```

The other form is an `agent` object that specifies both the id and the version. Because the string would pick up her experimental edit, Marta sends the object and names the tested version. Either way, the agent must exist and must not be archived, so a retired agent that she has archived can't be deployed.